**Decision Guide: Choosing a Tool Group in the Local Falcon MCP Server**

The Local Falcon MCP server is a Claude marketplace plugin that works with a user's Local Falcon account. Its tools fall into groups, and the question being asked points to the group that applies.

**If the question is about which locations are involved,** the location tools are `listAllLocalFalconLocations` and `getLocalFalconGoogleBusinessLocations`.

**When the work covers several locations and keywords on a schedule,** it belongs to the campaign tools. Campaigns are managed with `createLocalFalconCampaign`, `updateLocalFalconCampaign`, `runLocalFalconCampaign`, `pauseLocalFalconCampaign`, `resumeLocalFalconCampaign`, and `reactivateLocalFalconCampaign`. Their reports come from `listLocalFalconCampaignReports` and `getLocalFalconCampaignReport`.

**To learn how visibility has moved over time,** turn to the trend tools, `listLocalFalconTrendReports` and `getLocalFalconTrendReport`.

**A concern about unwanted changes to a Google Business Profile** calls for Falcon Guard, the feature that monitors profiles for such changes. Protection is handled by `addLocationsToFalconGuard`, `pauseFalconGuardProtection`, `resumeFalconGuardProtection`, and `removeFalconGuardProtection`, while `listLocalFalconGuardReports` and `getLocalFalconGuardReport` cover its reports.

**For the sentiment and topics found in reviews,** use `listLocalFalconReviewsAnalysisReports` and `getLocalFalconReviewsAnalysisReport`, which belong to the server's review analysis with sentiment and topic breakdowns.

**Where the goal is to find strategic opportunities,** the server supports researching competitors for that purpose.